**Respond in channels (Claude Tag)**

**Respond in channels** is a single on-or-off switch that some organizations see on the **Slack** page's **General** tab in Claude Tag settings, in place of **Respond in all channels** and the per-scope switches for individual workspaces and channels. Limiting Claude to a chosen list of channels requires those per-scope switches, so an organization that sees **Respond in channels** can't limit Claude that way. To keep Claude out of specific channels, it uses blocked channel patterns instead.